**Will we always have to type in a bundle ID to include Claude for Intune in a protection policy, or is that a temporary thing?**

It's temporary. Manual entry is needed only because Microsoft has not yet added Claude for Intune to its list of protected apps. Once Microsoft lists it, admins creating an app-protection policy in the Microsoft Intune admin center will pick Claude for Intune from the list of public apps and will no longer go through "Select custom apps." Until that happens, the app can't be searched for during policy creation, so choose "Select custom apps" and enter `com.anthropic.claudeforintune` to include it in your iOS/iPadOS policy.